Scratch files were filling a small disk, so Aiko, a research programmer, pointed Claude Code at another temporary folder. She set the environment variable `CLAUDE_CODE_TMPDIR` to `~/tmp` in a place where nothing expanded the tilde into her home directory. The value stayed as the literal text `~/tmp`, which is not a full path.

Claude Code 2.1.359, published January 5, 2027, added a warning for exactly this mistake. It appears when `CLAUDE_CODE_TMPDIR` isn't a full path, and also when the system temp folder isn't one, with an unexpanded `~/tmp` as the typical example. Aiko's correction is to write out the whole path to her folder:

```bash
export CLAUDE_CODE_TMPDIR=/home/aiko/tmp
```

Someone who never set the variable can still meet the warning, because it covers the system temp folder too.